**Is Project Glasswing a new general-purpose Claude model I can try for my chatbot?**

No. Project Glasswing is the project's name, and the model announced as part of it was Claude Mythos Preview. Anthropic announced on April 7, 2026 that Claude Mythos Preview was available as a gated research preview, which means access was restricted instead of open to all developers. Its stated purpose was defensive cybersecurity work, and access was invitation-only. A general chatbot falls outside that purpose, and without an invitation you had no route to the model under that announcement. More about the project and the preview is at anthropic.com/glasswing.